Developers at a manufacturing company report that once they sign in to the organization, Claude Code turns down every Microsoft Foundry request. Their administrator, Noor, finds a Foundry key and `ANTHROPIC_FOUNDRY_BASE_URL` in the computers' managed settings.

When the provider in the Enterprise Admin Console is Microsoft Foundry and the managed settings pair that base URL with `ANTHROPIC_FOUNDRY_API_KEY` or `ANTHROPIC_FOUNDRY_AUTH_TOKEN`, a sign-in overrides the base URL. Claude Code then refuses each Foundry request.

Noor has two remedies. She can replace the variable with `ANTHROPIC_FOUNDRY_RESOURCE`, set to the resource on the console's **Connection** page; setting both variables makes Foundry requests fail, so the base URL must go. If she wants to keep the address, she leaves it in the managed settings and enters the same one in **Azure AI Foundry base URL** on the **Connection** page, with no custom request headers set in either place.